**First week administering Claude Enterprise, and I mostly know Python. What do "yes" and "no" look like in code for a member who wants more usage, and will they hear about it?**

Both answers are methods on `client.beta.organization.spend_limits.increase_requests` in the Python SDK, part of the Spend Limits API. Each needs an Enterprise Admin API key with the `write:spend_limits` scope and returns an object with `id` and `status`.

```python
import anthropic

client = anthropic.Anthropic()
requests = client.beta.organization.spend_limits.increase_requests

# Yes: amount is the new limit in cents for USD ($750.00)
result = requests.approve(
    "slir_01AbCdEfGhIjKlMnOpQrSt", amount="75000", suppress_notification=True
)

# No: call this instead
# result = requests.deny("slir_01AbCdEfGhIjKlMnOpQrSt", suppress_notification=True)

print(result.id, result.status)
```

By default, Anthropic emails the member about either decision. `suppress_notification=True` stops that email, so leave it out if you want the member to receive Anthropic's message.